"I saved my instructions again this morning," a designer told the help desk at a furniture-design studio. The studio's setup checklist, which reads each member's saved instructions from the Compliance API, still showed her as having none and kept sending reminders.

Her account may be one whose instructions are withheld. On January 5, 2027, the Compliance API's user preferences endpoint, which is in beta, began withholding saved instructions for some members. The change affects some members who were part of a domain claim or who started moving their personal account's data into an organization. It does not apply to every member in those groups.

Affected members appear to have no instructions, and saving new ones later does not change that. The checklist should treat an empty result as "unknown" instead of "never set" and stop nagging on that basis. The Withheld instructions guide describes the behavior.